How can a developer tell whether a deployment's trigger actually started a session? Claude Managed Agents, a beta API, logs every attempt, whether the cron schedule fired it or someone ran it manually. A successful attempt leaves the created `session_id`, while a failed one leaves an `error.type`. That logged entry is the `deployment_run` record, recognizable by an ID that begins with `drun_`.